**Structured outputs turned off for Claude Fable and Claude Mythos**

If structured outputs are unavailable with Claude Fable or Claude Mythos models in the Claude Messages API, the organization's data handling setup is one possible cause. The feature is switched off for those models when two conditions hold together: the organization is under EFS ZDR (Enterprise Frontier Safeguards zero data retention, currently in beta), and it uses a customer-managed key.